While tidying up old app approvals, an identity administrator at a shipping company wants to clear the one his colleagues granted to Claude. They disconnected the company's tenant in Claude last week and assumed that was the end of it.

That approval was given for sensitivity label blocking, the Claude Enterprise beta that blocks content by Microsoft Purview label. Disconnecting leaves it in place, so it must be deleted in Microsoft Entra by an admin with at least the Cloud Application Administrator role:

1. Go to Entra ID > Enterprise apps.
2. Set the application type filter to All applications.
3. Open M365 Tenant Verification for Claude.
4. Go to Properties and click "Delete."

Deleting it removes the approval for every Claude organization connected to that tenant, so he first asks whether another division still has an organization connected.